A language-practice app on Claude Haiku 5.5 lets learners revise something they typed earlier in a chat. The developer wants to know how much of Claude's stored reasoning an edit spoils.

Claude Haiku 5.5 has preserved thinking, and its prefix check invalidates only thinking blocks that already follow a change. For a conversation with three finished turns, the results are:

| Change | Thinking 1 | Thinking 2 | Thinking 3 | New thinking 4 |
| --- | --- | --- | --- | --- |
| Append message 4 | valid | valid | valid | valid |
| Edit message 2 | valid | invalid | invalid | valid |
| Change `system` or `tools` | invalid | invalid | invalid | valid |

Reasoning that precedes the change survives, and so does whatever Claude produces afterward. Sending the learner's revision as a new final message invalidates nothing, which makes it the safe way to build the feature.